A scheduled Claude task in the cloud may wait for approval, or complete without tools that are on Needs approval, once an Enterprise organization has enabled the combined chat and Cowork experience. Apart from that, members' scheduled tasks and session history continue without being rebuilt or edited. Tasks on members' own computers are affected by a different action, disabling Cowork for a role or the organization, which is distinct from turning on Chat and Cowork unified.